Just-in-time learning in the flow of work, with "enterprise-grade security and scalability," is the outcome Udemy claims for its plugin in the Claude plugin marketplace. By Udemy's account, personalized search and recommendations are how employees find and reach expertly curated courses, and that access is what makes such learning possible. The product carrying these claims is Udemy Business MCP.